No apply is exempt from review when you manage an Amazon S3 bucket for customer-owned storage, the Enterprise Frontier Safeguards (beta) feature, with the Terraform file from the Claude Console. A repeat run calls for the same reading as the initial one. On the initial run, any resource marked for destruction means you stop and don't confirm. What you read each time, before answering `yes`, is the plan that Terraform shows.